**I just saved the app-protection policy for Claude for Intune. Can I send the company-wide announcement now, and how do I know the policy took?**

Hold the announcement for a bit. Allow about 30 minutes for the policy to reach your employees, then ask a single employee to sign in to Claude for Intune as a test before you tell everyone else. To verify the result, open the Microsoft Intune admin center and go to "Apps," then "Monitor," then "App protection status." That employee should have Claude for Intune listed with your policy shown as applied. The test matters because an employee whom the policy doesn't cover is signed out of Claude for Intune right after signing in.